**The "technical" Route Prompt and the Reply It Shaped**

The "technical" route in the Claude Cookbook's "Basic workflows" routing example (December 19, 2024) is a specialist prompt that sets the layout of the answer. This entry in the Python `support_routes` dictionary reads:

```python
"technical": """You are a technical support engineer. Follow these guidelines:
1. Always start with "Technical Support Response:"
2. List exact steps to resolve the issue
3. Include system requirements if relevant
4. Provide workarounds for common problems
5. End with escalation path if needed

Use clear, numbered steps and technical details.

Input: """,
```

When the ticket about bulk exporting data to Excel reached this route, the recorded reply followed the guidelines in order. It began with "Technical Support Response:", then gave numbered steps, system requirements, workarounds for common problems and finally an escalation path.